OWASP security headers are, according to the Zoom plugin's quick start, required for Zoom Marketplace approval. The Hello World Zoom App sets four of them in an Express middleware: Strict-Transport-Security, X-Content-Type-Options, Content-Security-Policy and Referrer-Policy. The content security policy uses `frame-ancestors` with the values `'self'`, `zoom.us` and `*.zoom.us`.

```javascript
app.use((req, res, next) => {
  res.setHeader('Strict-Transport-Security', 'max-age=31536000');
  res.setHeader('X-Content-Type-Options', 'nosniff');
  res.setHeader('Content-Security-Policy', "frame-ancestors 'self' zoom.us *.zoom.us");
  res.setHeader('Referrer-Policy', 'same-origin');
  next();
});
```